Description is the competency in the 4D Framework for AI Fluency that covers how you communicate effectively with AI systems. The framework's other three competencies are Delegation, Discernment and Diligence. Description belongs to the Description-Discernment loop, where it is paired with Discernment, the critical evaluation of AI's work. This loop guides effective day-to-day interactions with AI.